The name Claude Models on Google Cloud (Anthropic managed) refers to one of the two Google Cloud offerings for Claude. In this offering, Anthropic runs the Claude API, and customers reach that API through their own Google Cloud project. Google Cloud takes care of two jobs: controlling access and handling billing. Because a second Google Cloud offering exists, the "(Anthropic managed)" part of the name matters when you identify which one an account uses.